**Q: Getting a 403 from Claude on Google Cloud (Anthropic managed). What now?**

Google Cloud sends HTTP 403 when the caller lacks permission. On Claude Models on Google Cloud (Anthropic managed), make two checks on the project you're calling.

1. Confirm that the `claude.googleapis.com` service is enabled. Run this with your project ID and look for that name in the output:

```bash
gcloud services list --enabled --project=my-project-id
```

2. Confirm that your account holds `roles/claude.user` or `roles/claude.admin` on that project.

Both checks can pass while the error persists, because a role that was just granted or a service that was just enabled can take a moment to apply. In that case, wait briefly and send the request again.